Wei runs infrastructure for a small logistics company. A vendor has launched a new site, and he wants his Go onboarding script to record that domain against the group of settings his dispatch team uses.

Creating a domain on a Claude Tag bundle is a beta operation in the Anthropic Go SDK, done with `client.Beta.Organization.ClaudeTag.Bundles.Domains.New`. Wei passes a context, the bundle's ID as the string `bundleID`, and a struct of type `anthropic.BetaOrganizationClaudeTagBundleDomainNewParams`. The request is a POST to `/v1/organizations/claude_tag/bundles/{bundle_id}/domains`, and the result is a `*anthropic.BetaClaudeTagBundleDomain` together with an error value.

```go
var params anthropic.BetaOrganizationClaudeTagBundleDomainNewParams
// fill in params
domain, err := client.Beta.Organization.ClaudeTag.Bundles.Domains.New(ctx, bundleID, params)
if err != nil {
	return err
}
```

The variable `client` is his SDK client, and `domain` is the newly created entry.